**Our provisioned VMs listen on port 2222. How does an `sshHostCommands` script tell Claude Desktop?**

*Also, the project folder differs per machine, so the fixed folder in my settings entry doesn't always fit.*

Print a JSON object on standard output in place of the one-line host format. `sshHost` is required, and `sshPort` is optional and must be a number:

```json
{"sshHost": "dev@devbox-1234.example.com", "sshPort": 2222}
```

For the folder, include `startDirectory` in the same object. That value replaces the `startDirectory` in the `sshHostCommands` entry, the setting whose command creates the machine:

```json
{"sshHost": "dev@devbox-1234.example.com", "sshPort": 2222, "startDirectory": "~/project"}
```

Claude Desktop expects exactly one object, nothing else on standard output, and exit code 0.